A café owner named Lena needs cups and lids before a weekend festival and wants a note sent to her supplier. Her own drafts tend to ramble and begin with "sorry to bother you."

The inventory-planner skill in Anthropic's Small Business plugin tells Claude to keep a vendor email short and lists its useful content:

- what is being ordered, or a reference to the attached purchase order
- when the owner needs it by, and why if the timing is tight
- any question, such as availability, a substitution or a price check
- how the owner wants confirmation

Three things are to be avoided: apologizing for ordering, over-explaining, and any pleasantry the owner would not actually write. Lena's timing is tight, so her email would mention the festival and drop the apology. In the skill's worked example, the vendor email runs three sentences.